**Q: Polyglot team: services in C#, Java, PHP and Rust, plus shell scripts. What is the user profile filter called in each when listing External Storage?**

External Storage is the Claude Admin API's term for registered buckets, such as customer-held buckets for Enterprise Frontier Safeguards (EFS). The HTTP filter on `GET /v1/organizations/external_storage` is `user_profile_ids[]`, and it takes up to 10 IDs. Its spelling in each client:

- Python, TypeScript and Ruby: `user_profile_ids`
- C#: `UserProfileIds`
- Go: `UserProfileIDs`
- Java: `.addUserProfileId()`
- PHP: `userProfileIDs`
- Rust: `.user_profile_ids()`
- CLI: `--user-profile-id`

Capitalization is the usual trap. C# ends in `Ids`, while Go and PHP end in `IDs`. The Java method and the CLI flag use the singular form, and TypeScript keeps the underscores.